Verifying that a CDK stack has the right number of resources, the right resource properties (a Lambda function's runtime, for instance) and the expected IAM policies is the purpose of the infrastructure tests in projects planned for Anthropic's archived long-horizon coding agent demo. Such tests are written with `aws-cdk-lib/assertions` and placed in the `infrastructure/test/` directory. A build plan describes them in the `cdk_testing` element of `BUILD_PLAN_TEMPLATE.md` in riv2025-long-horizon-coding-agent-demo.